**Screen share events in the Zoom Video SDK for Web**

The screen share events documented for the Zoom Video SDK for Web in the Zoom plugin's API reference number four. `active-share-change` gives the share's active state, `peer-share-state-change` reports a change in a peer's share, `passively-stop-share` fires when a share is stopped passively, and `share-content-dimension-change` fires when the share size changes. The first uses `state` values, while the second uses `action` values.

```
active-share-change             {state: 'Active'|'Inactive', userId}
peer-share-state-change         {action: 'Start'|'Stop', userId}
passively-stop-share            PassiveStopShareReason
share-content-dimension-change  {width, height, type}
```